**Latency matters for the agent I'm building on Claude Managed Agents. Is there a quicker mode, and can I use it with Claude Opus 5?**

Fast mode exists, and you request it through `speed` inside the agent's `model` object:

```
{id: "claude-opus-5-5", speed: "fast"}
```

Claude Opus 5 supports it in Managed Agents (beta), but only on the Claude API. Claude Opus 5.5 has wider coverage: it runs fast mode both on the Claude API and on Claude Models on Google Cloud (Anthropic managed). If your agent runs on Google Cloud, Claude Opus 5.5 is therefore the one to choose. These availability rules describe Managed Agents specifically, so check Messages API requests and other platforms separately. A bare model string gives `standard` speed, which means the object form is needed here.